**Q: I've built templates for years and I'm wary of tools that pad them. What exactly happens when job-post-builder notices my offer letter is missing something it thinks should be there?**

It asks you first. The job-post-builder skill in Anthropic's Small Business plugin defines a merge step with four parts for Claude to follow:

1. Map the sections of your existing document against the matching reference file, which is the skill's checklist for that document type.
2. Identify what the reference file contains that your version does not.
3. Raise the gaps in one question before any writing begins.
4. Add the missing components only if you confirm.

The skill closes the procedure with the instruction "Never silently expand their format." If you decline, the missing components stay out of your offer letter.